"Building evals" is a Claude Cookbook recipe, published March 3, 2024, about measuring how well Claude performs on a task. It treats optimizing Claude's accuracy as an empirical science and as a process of continuous improvement. An eval is an evaluation of the model's outputs, and the recipe calls a good system for offline evaluation critical to success. Such a system shows whether a change to a prompt improved a key metric, and it helps gauge whether the model is good enough to launch into production.